Claude for PowerPoint can create a new deck from a prompt. A prompt is the user's description of what they need, and a deck is the set of slides that makes up a presentation. Given that description, Claude generates the slides for the new presentation, and the user stays in the PowerPoint app throughout. Claude in PowerPoint is another name for this product.